`allowedPluginMarketplaces` and `orgPluginSettings` are the only two keys in the Plugins category of managed configuration for Claude Desktop on 3P, the third-party deployment of the desktop app. The first is shown in the app as "Plugin marketplaces" and the second as "Organization plugin settings". Both carry the Admin Console badge, which means they also work in that kind of deployment.